**How many different people used a connector**

Adding up daily user totals would count someone twice if they used a connector on both Monday and Tuesday. The Claude API's connector analytics does not add them: over a date range it recounts unique users exactly across the window, and for a single `date` it reports that day's unique users. Claude Enterprise organizations get this value from `GET /v1/organizations/analytics/connectors` (Get Connector Usage) with a `read:analytics` key, passing `starting_date` for a range. The field is `distinct_user_count`.